By default, the prompt cache lifetime (TTL) for Claude Code on Amazon Bedrock is 5 minutes. You can ask for one hour instead, at a higher billing rate than the default, by setting `ENABLE_PROMPT_CACHING_1H=1`. If you need prompt caching switched off, a different optional variable does that: `DISABLE_PROMPT_CACHING=1`. In PowerShell, the equivalents are `$env:ENABLE_PROMPT_CACHING_1H = "1"` and `$env:DISABLE_PROMPT_CACHING = "1"`.